**`disable-model-invocation` in Claude Code skills**

`disable-model-invocation` is a frontmatter field in a Claude Code skill's `SKILL.md`. Setting it to `true` prevents Claude from triggering the skill automatically, while you can still run the skill by typing `/skill-name`. The field suits task skills, which hold step-by-step instructions for an action such as a deployment. If the frontmatter YAML is invalid, the skill can load without this limit.

```yaml
---
name: deploy
description: Deploy the application to production
disable-model-invocation: true
---
```